**Outages, rate limits and unwritable files during log verification**

Retries can run out against network trouble, rate limiting or server errors while you verify the Access Transparency transparency log (beta). The API can also answer unexpectedly, a state or `--save` file can prove unwritable, or an event in `events FILE` can sit at an index that no published checkpoint reaches before the wait ends. The check stops unfinished and should be repeated, with `run` keeping its verified progress in the state file. `axt-verify` uses exit status `3` here. If it keeps recurring once a run has succeeded, escalate.